The ticket-triage skill in Anthropic's customer-support plugin does not end at the assessment. After presenting a triage, Claude is told to offer four possible next steps: drafting a full response to the customer, searching for more context on the issue, checking whether it is a known bug in the tracker, or escalating. For the last option the skill's wording is "Should I escalate this? I can package it with /customer-escalation."